**Q: In Claude Code's fullscreen mode I highlight text with the mouse, press Esc to stop Claude, and the highlight stays there. Didn't Esc use to remove it?**

It did, until Claude Code 2.1.234 (August 17, 2026). That release changed Esc in fullscreen mode so that it no longer cleared a mouse text selection. The key still interrupted Claude or dismissed what was open, as usual, and the selected text stayed highlighted afterward.

If you want a key that removes the highlight, the same release added a keybinding action named `selection:clear`. Binding a key to it clears an in-app text selection, and the action also works in the agents view.